Aiding and abetting breach of fiduciary duty has a four-element baseline in the element templates of the claim-chart skill, which ships in Anthropic's litigation-legal plugin. The template lists the existence of a fiduciary duty, breach of that duty by the fiduciary, knowing participation in the breach by the defendant, and damages proximately caused. As with every template in the file, the jurisdiction's pattern jury instruction or governing statute controls, and the list is confirmed with the user before mapping.